Code that infers from an idle reason that all scripts have finished can be wrong in Claude Managed Agents (beta) with async tools. Say you answer the only call still waiting on you, or the server resumes its work on a `running` thread, and an `exhausted` error (a `session.error` with `retry_status` type `exhausted`) from outside a model request comes as the thread starts to run again. Scripts remain open at that point, yet the thread goes idle with `retries_exhausted`.